**`client.beta.organization.rate_limits.list` (Anthropic Python SDK, beta)**

`client.beta.organization.rate_limits.list(**params)` lists the rate limits of an organization. In the Anthropic Python SDK it sits in the beta namespace of the `client` object, sends GET /v1/organizations/rate_limits, and returns `SyncPageCursor[BetaOrganizationRateLimit]`. The organization-level `rate_limits` resource has no other method: `list` is all it offers, with no `retrieve`, `update` or `delete` beside it.

```python
limits = client.beta.organization.rate_limits.list(**params)
# SyncPageCursor[BetaOrganizationRateLimit]
```